HOST.md is the presenter runbook for Agent Battle, the Claude Managed Agents Minecraft workshop in Anthropic's anthropics/cwc-workshops repository. It says a host needs exactly "one thing" to run the event: the event server, deployed somewhere with a stable public URL. The remaining work is done in a web admin panel, where the host opens the scoring window, resets the board and watches who is connected. According to the runbook, none of this calls for a shell, SSH or an on-call engineer.